Lena, a microbiologist, asks an AI how to improve an experiment and receives advice that could have come from any introductory textbook. She keeps a text file describing her project and pastes it in at the start of each session, except when she forgets.

Claude Academy's AI Fluency for Scientists (beta) explains the symptom: AIs tend to give generic answers unless they have context about your work. The part of the course titled "Give AI the context and goals it needs" shows what an AI needs to know in order to be helpful and how to make that context persist between sessions. After completing it, Lena would have an AI that already knows her research, her methods and her goals, along with five experiments to try with it.